To be notified whenever an agent session goes idle, for instance because it needs your approval, subscribe to the Claude Managed Agents (beta) webhook `session.status_idled`. A delivery does not imply an approval request, since any cause of idleness triggers it. When you then list the session's events to learn the cause, the name to filter on changes: the session event is `session.status_idle`, one letter shorter than the webhook's name.